A hand-rolled `fetch` wrapper in a board-game rules assistant attaches a Google access token and assembles the address for every Claude request. The TypeScript developer who wrote it would like to delete it and let a library do the job.

For Claude Models on Google Cloud (Anthropic managed), the Anthropic-operated Claude API accessed with Google credentials, TypeScript has a dedicated package named `@anthropic-ai/google-cloud-sdk`. It exports the client class `AnthropicGoogleCloud`.

```bash
npm install @anthropic-ai/google-cloud-sdk
```

```typescript
import { AnthropicGoogleCloud } from "@anthropic-ai/google-cloud-sdk";

const client = new AnthropicGoogleCloud();
```

The client builds the endpoint itself from the project ID, workspace ID and location, so the address-building code goes away. A workspace ID, which starts with `wrkspc_`, can be set in `ANTHROPIC_GOOGLE_CLOUD_WORKSPACE_ID`. Calls then look like those on `Anthropic()`, for example `client.messages.create(...)`. The client is in beta, and the latest release is the one to install.